The QuickDesign skill's reference `first-frame-not-camera-motion.md`, in anthropics/claude-plugins-community, recommends writing the starting framing of a Seedance 2.0 R2V (reference-to-video) segment as a still composition. Its example phrasings include "Medium shot framing chest-up", "Over-the-shoulder, with the laptop screen visible in foreground", "Wide shot, full body in frame, environment dominant" and "Vertical 9:16 selfie POV — face fills the upper two-thirds of the frame". Each one states what the frame contains when the segment opens.